**`/skill-doctor` requirements and limits**

`/skill-doctor`, the Claude Code command that reports skill cost and usage, requires Claude Code v2.1.252 or later. It isn't available in sessions that skip feature-flag fetching. It also doesn't produce a report over Remote Control from a phone or browser, where Claude Code replies with this message:

```text
Skill usage reports are not available on this connection.
```

Run the command in the terminal on the machine where the session is running.